**Reading a deployment run from the shell with an API key**

Someone with an API key in `ANTHROPIC_API_KEY` and a run identifier in `DEPLOYMENT_RUN_ID` can fetch a Managed Agents deployment run, the stored record of one deployment execution, directly from the Claude API:

```bash
curl https://api.anthropic.com/v1/deployment_runs/$DEPLOYMENT_RUN_ID \
    -H 'anthropic-version: 2026-10-21' \
    -H 'anthropic-beta: managed-agents-2026-04-01' \
    -H "Authorization: Bearer $ANTHROPIC_API_KEY"
```

Three headers accompany the URL: the version, the beta value and the bearer authorization. The command calls the beta endpoint named Get Deployment Run.